Optilogic, the supply chain platform listed in the Claude Marketplace, requires an Optilogic account before it can be used with Claude. The account may be free or paid. The user is redirected to Optilogic to sign in and authorize access. According to the listing, the user's data and models stay secure and isolated in their own account.